Being able to inspect and change an automation at any time depends on being able to see it. For automations and AI Agents built from Claude through the Make plugin, the place to look is Make's visual landscape. The plugin's listing in the Claude marketplace states that everything remains visible there, and gives that visibility as the reason users can review and alter their work whenever they choose.